Accuracy and reliability are critical for a fintech platform that handles sensitive financial data, and CRED in India got more of both from a model that did better than others in iterative development workflows, especially the Build-Test-Fix loop. The same model could turn complex problems into actionable steps, a skill that became essential to how CRED worked. According to Anthropic's customer story on CRED, that model was Claude Sonnet 4.